`configLibrary/` is the folder in the application-data directory of Claude Desktop on third-party (3P) that stores locally authored configuration, meaning the settings made in the in-app configuration window. API keys inside these files are encrypted where the app can use the device's secure storage. The configuration in this folder is not necessarily final, because a managed profile can replace it.